# Four clocks in one record: the timestamps of a Claude Academy enrollment

The Admin API describes a member's participation in a Claude Academy course with an enrollment object. Its fields are `type` (set to `academy_enrollment`), `id`, `actor`, `course_id`, `course_title`, `status`, `created_at`, `updated_at` and `badge_issued_at`. A member holds no more than one enrollment per course, so one record carries all the dates for that pairing. Every time is in UTC, and each of the four answers a different question.

**When did the member sign up?** `created_at` marks the first enrollment. If the enrollment came from Skilljar, the former course site, the value is Skilljar's date.

**When did the member finish?** The answer is nested in `status.completed_at`. That field exists only when `status.type` is `completed`. Even then it can be `null`, which means that the completion date is unknown.

**When was the badge awarded?** `badge_issued_at` gives that moment, and it is `null` for a member who doesn't have the course's badge.

**When did the record last change?** `updated_at` is the latest of these events: Claude Academy recording the enrollment, the last change to its status or badge, and the member moving it to your organization. The SDKs spell it `UpdatedAt` in C# and Go, `updatedAt()` in Java and `updatedAt` in PHP. It is a poor signal of activity, because working through lessons leaves it untouched unless the status changes.

This excerpt shows an unfinished course, with no `completed_at` inside `status`:

```json
{
  "id": "acen_01JABCDEFGHXYZ",
  "course_id": "acco_tk9do23ky8ac",
  "status": { "type": "in_progress" },
  "created_at": "2026-10-03T16:20:00Z",
  "updated_at": "2026-10-04T09:12:30.500000Z",
  "badge_issued_at": null
}
```